# One Ticket, Start to Finish: A Trace Through a Claude Classifier in Python

A customer writes, "My parcel hasn't moved in a week. Where is it?" This trace follows that ticket through Anthropic's deployment example for ticket routing, which uses the Python SDK.

**The request.** The ticket text is inserted into `classification_prompt`, a template that asks for a one-sentence summary in `<summary>` tags and a category label in `<intent>` tags. Instructions, examples and ticket all travel together in one message with the `user` role.

```python
client = anthropic.Anthropic()
DEFAULT_MODEL = "claude-haiku-5-5"

message = client.messages.create(
    model=DEFAULT_MODEL,
    max_tokens=2048,
    output_config={"effort": "low"},
    messages=[{"role": "user", "content": classification_prompt}],
    stream=False,
)
```

Claude Haiku 5.5 receives the call at `low` effort with a limit of 2048 tokens. The evaluation variant of this function uses the same model, limit and effort.

**The wait.** Because `stream=False` is set, the reply arrives whole. That suits the parser, which reads the complete response at once.

**The reply.** Suppose Claude does not decline and the text is:

```
<summary>The user asks where a delayed parcel is.</summary>
<intent>Order Tracking</intent>
```

**The extraction.** The code takes the first content block whose type is `text`, or `""` if there is none, and searches it twice.

```python
summary_and_intent = next(
    (block.text for block in message.content if block.type == "text"), ""
)
summary_match = re.search(
    r"<summary>(.*?)</summary>", summary_and_intent, re.DOTALL
)
intent_match = re.search(r"<intent>(.*?)</intent>", summary_and_intent, re.DOTALL)
```

Here `intent_match.group(1).strip()` yields `Order Tracking`, which can be used alone to decide who gets the ticket. The function returns `summary, intent` to its caller.